`max_tokens` should not be set to a large value on a Claude API request unless the request uses the streaming Messages API or the Message Batches API. The reason is the network. Some networks might drop an idle connection after a variable period of time, and the request can then fail or time out with no response from Anthropic. Streaming and batches are worth considering for any long-running request, and especially for one that lasts over 10 minutes.